**Must `ApiKey` be set on the C# client?**

*I thought `ApiKey` was required in the Anthropic C# SDK, yet a teammate's code sets neither `ApiKey` nor `AuthToken`. Can that work? And what happens if there's truly no credential?*

It can work. What `AnthropicClient` needs in order to call the Claude API is a credential, but you aren't obliged to supply it through those two options. The client is able to find one from a CLI sign-in or from Workload Identity Federation. Your teammate's client may be relying on one of those, or on the `ANTHROPIC_API_KEY` or `ANTHROPIC_AUTH_TOKEN` environment variables.

If there is no credential at all, the API rejects the request with a 401 error.